Camille teaches a web development course and is preparing a lesson in which students give Claude Code a task that runs in the cloud. She expects a sharp student to ask whether the remote machine reaches the internet directly, with nothing in between.

The answer for Anthropic-hosted Claude Code cloud sessions is that something does sit in between. Each session runs in a virtual machine (VM), and network traffic going out from that VM passes through a security proxy. The proxy has two purposes: logging and abuse prevention.

Camille can tell her class that outbound connections from the session's VM are routed through this proxy. She adds that the statement is about sessions hosted by Anthropic, which is the default, since organizations can also route cloud sessions to a self-hosted environment on infrastructure they control.